**All I kept from last night's Claude batch job is its ID. How do I pull the answers out in Python?**

Pass that ID to `client.messages.batches.results()` in the Anthropic Python SDK. Timing matters: the results of a Message Batch (a group of Messages API requests submitted together) are available once the batch has been processed, which is indicated by `.processing_status == 'ended'`.

```python
import anthropic

client = anthropic.Anthropic()
batch_id = "batch_abc123"
result_stream = client.messages.batches.results(batch_id)
for entry in result_stream:
    if entry.result.type == "succeeded":
        print(entry.result.message.content)
```

The call gives you entries to loop over. Keep the `if` line: the pattern looks at `entry.result.type` first and reads `entry.result.message.content` only for entries whose type is `"succeeded"`.